**Q: Harvey: what is it and who uses it?**

Harvey is domain-specific AI for legal and professional services, and it is one of the businesses in Powered by Claude, the curated directory on claude.com of companies that use Claude. The product streamlines workflows in four areas: contract analysis, due diligence, compliance and litigation. On the question of customers, Harvey's listing says that global law firms and Fortune 500 enterprises use it to drive efficiency, value and faster, smarter decision-making across their operations. The directory places Harvey in the Communications and Business intelligence categories.